The developer portal is where a builder finds usage figures for anything listed in Anthropic's directory, the catalog inside Claude at claude.ai/directory where people find and add plugins and connectors. This holds for both kinds of listing: a plugin, which is a package people add once and use across Claude's surfaces, and a connector, which points at an MCP server the builder hosts. Figures for a plugin that is distributed without a directory listing are in Claude Code or on the plugin's page in claude.ai instead.